Some steps in a process should not vary from one run to the next: calculating a variance, making a structured comparison, formatting a chart, reformatting a doc. In Claude Cowork, those steps can be handled by small pieces of code that Claude runs, stored inside a skill, the reusable playbook folder Claude follows for a matching task. These pieces of code are the skill's scripts.